The Smart Embed Event Contract, a phone-skill reference in the partner-built Zoom plugin for Claude, opens with its list of core initialization and command messages for Zoom Smart Embed. There are five of them:

```
zp-init-config
zp-make-call
zp-input-sms
zp-contact-search-response
zp-contact-match-response
```

The contract keeps these messages in a group of their own, apart from the event types that Smart Embed emits.